What Claude Managed Agents (beta) delivers is a fully managed environment in which Claude acts as an autonomous agent. There Claude can securely:

- run code
- run commands
- read files
- browse the web

The harness, the pre-built layer that drives the agent, has prompt caching, compaction and other performance optimizations built in, aimed at high-quality and efficient agent outputs.